Managed settings let an administrator disable Claude Code dynamic workflows, the scripts that orchestrate many subagents, for an entire organization by setting `"disableWorkflows": true`. The toggle on the Claude Code admin settings page, https://claude.ai/admin-settings/claude-code, is the other organization-wide route. One caveat: relying solely on that admin toggle or on server-managed settings leaves workflows able to run when `ANTHROPIC_BASE_URL` points at an LLM gateway.